**Recovering when Terraform can't confirm a federation rule exists**

Because the Claude API replies "not found" to a federation profile or login without working `org:admin` access, Terraform has no way to know whether a managed federation resource, service account or workspace service account is still there. The Anthropic Terraform provider therefore leaves state intact and stops plans, applies and destroys. Supply the managing provider block with a credential that has `org:admin`, make sure its user or service account has the admin organization role, and try again. You'll recognize the situation by an error such as "Cannot tell whether the resource exists".